Before a weekly meeting, a clinical professor supervising family law students wants each student to arrive knowing which unknowns need a call to the client, which need library time, and which need her judgment.

The memo skill of the legal-clinic plugin in Anthropic's claude-for-legal repository sorts unknowns along those lines. Its open questions are the things the memo can't answer without more information, and Claude groups them into three kinds. Factual questions cover what is not yet known from the client. Legal questions cover what needs research, and these feed the `/research-start` command. Strategic questions are judgment calls for the student and professor, meant for discussion between them. After running `/legal-clinic:memo`, a student can take the Factual list back to the client, run `/research-start` on the Legal list, and bring the Strategic list to the meeting.